**`openTelemetry(...)` with an options object on the Anthropic Java client builder**

`openTelemetry(...)` on `AnthropicOkHttpClient.builder()` accepts an `OpenTelemetryOptions` object that configures tracing for that one client. The tracer provider is set directly on the options builder. The content mode is nested one level deeper, inside `traces(...)`, and takes an `OpenTelemetryContentMode` value. Beginning with `OpenTelemetryOptions.fromEnv()` preserves the options that `fromEnv()` read.

```java
var envOptions = OpenTelemetryOptions.fromEnv();
var client = AnthropicOkHttpClient.builder()
    .fromEnv()
    .openTelemetry(envOptions.toBuilder()
        .tracerProvider(tracerProvider)
        .traces(envOptions.traces().toBuilder()
            .contentMode(OpenTelemetryContentMode.CONTENT)
            .build())
        .build())
    .build();
```